A language-learning app's engineer rebuilt the signing root with a new key but kept the same name on it. The server's certificate, issued earlier from the old root for Claude's lesson-content tools, still shows the expected issuer name, so it looks reusable.

A matching name isn't what an MCP tunnel in Claude Enterprise asks for. A server certificate that you issue must have an `AuthorityKeyIdentifier` extension, and its value must match the `SubjectKeyIdentifier` of the certificate authority (CA). The engineer should compare those two values and issue a new server certificate directly from the CA that is active on the tunnel.

One more extension deserves a look during reissue. `ExtendedKeyUsage` can be absent, but if the certificate has it, the extension must include `serverAuth`.